Reviewing an existing commerce agent with the commerce-builder plugin (anthropics/commerce-agents) does not commit the user to converting anything. Mapping the agent, recording decisions and building the conversion table fill the first three steps, and a review alone finishes at that point. Conversion of the user's chosen rows comes only in the fourth step. The user can say where the agent's code is and, if known, what prompted the review. With no agent available to read, the process halts and points to `/scaffold-commerce-agent` instead. These steps make up the Claude Code command `/review-commerce-agent`.